**Asking support about a fallback credit problem**

A fallback credit flow on Claude Platform spans two calls. The first is refused and can return a credit token, and the second retries on another model with that token so that caching the conversation isn't paid for again (beta `fallback-credit-2026-07-01`). When a token is rejected or a credit doesn't apply and help is needed, identify both calls to support by sending the refusal's request ID together with the retry's request ID.